An agent that must stay within both zero data retention (ZDR) and HIPAA readiness on the Claude API still has a working toolkit. It can send ordinary requests, use a context of 1M tokens, stream tool calls, run shell commands, edit text and keep memory. The features behind those abilities are the Messages API (`/v1/messages`), the 1M token context window, fine-grained tool streaming, and the `bash`, `text_editor` and `memory` tools, all eligible for Legacy ZDR, the beta EFS ZDR and HIPAA readiness.